**Q: If I give `/people-report` from Anthropic's human-resources plugin a spreadsheet, is Claude told to just crunch the numbers and hand them back without any advice?**

No. The people-report skill, in Anthropic's knowledge-work-plugins repository, tells Claude to follow a five-step approach that starts before the analysis and ends with recommendations:

1. Understand the question the user is trying to answer.
2. Identify the right data, whether uploaded, pasted, or pulled from an HRIS (human resources information system).
3. Analyze it with appropriate statistical methods.
4. Present findings with context and caveats.
5. Recommend specific actions based on the data.

Calculation is therefore the third step, and the skill instructs Claude to finish by proposing actions that the data supports.